**Is there a TTL parameter for Claude message threads? I want mine pinned at one hour.**

No parameter exists for that. For message threads (the Messages API beta, header `message-threads-2026-08-12`, that keeps a conversation server-side between turns), the API picks the retention time each time it stores a response, and callers can't set it. Threads are best-effort and short-lived. Design around expiry 5 minutes after the last response that the API stored, and allow for a thread ending sooner. The API may choose a longer time, up to 1 hour and possibly different from one response to the next, but you shouldn't depend on it. In every case, a thread is deleted no more than 1 hour after its last use.